`pyvar-credit-risk` is the skill included in the Pyvar Credit Risk plugin, which is listed in the Claude plugin marketplace. According to the plugin's listing, the skill runs pyvar's 55 credit-risk functions, and it runs them on the live pyvar.com API. The listing labels this component as a Skill under what the plugin includes.